# Test plan: header selection in a hand-written Managed Agents HTTP client

**Scope.** Our service calls Claude Managed Agents (beta) over raw HTTP, without an Anthropic SDK, so it chooses the `anthropic-beta` value for each request itself. These tests assert on outgoing headers.

**Group A: core features.** Agents, Environments, Sessions, Events, Session Resources and Session Threads are all enabled by one value. Build a request for each of the six, including `POST /v1/agents` and `POST /v1/sessions`, and assert:

```
anthropic-beta: managed-agents-2026-04-01
```

**Group B: memory stores.** These endpoints have a different value, which replaces the first one there. Assert:

```
anthropic-beta: agent-memory-2026-07-22
```

Add a negative assertion that `managed-agents-2026-04-01` is absent from these requests. The API answers a memory store request carrying both values with HTTP 400, so the client must never build one.

**Group C: skills.** The Claude Skills API is no longer in beta. Assert that Skills API requests leave the client with no beta header.

**Group D: a session's files.** A file listing filtered by `scope_id` returns the files of one Managed Agents session and requires the Managed Agents value. Assert that the request includes `anthropic-beta: managed-agents-2026-04-01`.

**Manual cross-check for Group D.** Compare the client's result with the `ant` CLI, which also needs the value stated explicitly:

```bash
ant beta:files list --scope-id "$SESSION_ID" --beta managed-agents-2026-04-01
```

**Exit criterion.** Every request in Groups A and D carries the Managed Agents value, Group B carries the memory value without it, and Group C carries none.